Before an election-night broadcast, a radio network wants the next build of its rundown-writing plugin stored and ready, while producers keep working with the build they rehearsed on. A pinned plugin in the Claude Enterprise Plugins API behaves this way. A plugin is pinned when it is fixed to a chosen served version, and its `served_version_pinned` field reads `true`.

When `POST /v1/organizations/plugins/{plugin_id}/versions` targets a pinned plugin, the new version is stored and nothing more. Members do not receive it until someone selects it as the served version. In the Python SDK, that later step looks like this:

```python
import anthropic

client = anthropic.Anthropic()

plugin = client.organization.plugins.update(
    "plugin_01Hq3vX8kZcN2mB7pR4tY9wL",
    served_version_id="pluginver_01Jd5sK2nQ8wE4rT6yU1iO3p",
)
```

Both requests need the `write:plugins` scope. A pinned plugin cannot be unpinned through the API or in claude.ai.